**Q: As our org's Owner, I see two MCP tunnels listed after the beta replacement. How do I archive the right one, and is there prep work?**

Tell them apart by domain. Open the tunnel that has the old domain, then select **Archive** in its three-dot menu. Check the domain carefully, because archiving is permanent.

There are no tokens to clear beforehand: a Claude Enterprise tunnel marked "This is a beta tunnel" has no connect tokens or setup tokens to revoke. The prerequisite is sequence. The old connectors should be removed and every old install stopped before you archive, and the old credentials get deleted afterward.